**Finding who owns a Code Artifact**

To learn who owns an Artifact listed by the Claude Compliance API at `GET /v1/compliance/apps/code/artifacts`, look in two places. In the List Code Artifacts example response, the tagged ID `user_01WxYzAbCdEfGhJkMnPqRsTu`, with its `user_` prefix, shows up in `owner_user_id` and again as `id` inside the `user` object. The owner's email is only in that object, under `email_address`. The object is null if an agent session published the Artifact, the account was deleted, or the owner has left the organizations the key may read.